Suppose an organization allows a Claude Code marketplace (a plugin catalog) but wants one plugin in it blocked. The allowlist, `strictKnownMarketplaces`, can't express that, because it works on marketplace sources and not on the plugins they list. The control that does the job is a `false` value for that plugin in managed settings under `enabledPlugins`:

```json
{
  "enabledPlugins": {
    "code-formatter@your-marketplace": false
  }
}
```